**Describing the partner organization in a board summary**

A district professional development coordinator is writing a one-page summary for the school board about an AI course he hopes to offer. The course is AI Fluency for K-12 Educators on Claude Academy, and one board member has asked what kind of organization worked on it with Anthropic.

That partner is Teach For America. It is a leadership development organization for those who want to co-create a more just world alongside young people in their communities. The course resulted from its partnership with Anthropic.

The coordinator can use that description in his summary and add what the organization did for the course: it supplied real classroom examples, applied pedagogical expertise (knowledge of how teaching and learning work), and piloted exercises directly with teachers.